**Q: What can go in the `iss` value of an MCP auth response? Is a close match to my issuer URL fine, maybe with a query string added?**

No. SEP-2468, a Final Model Context Protocol (MCP) proposal created 2026-03-25, sets two MUST rules for the issuer (`iss`) parameter in an authorization response. First, the value has to exactly match the issuer identifier that the authorization server advertises through metadata discovery, so a near match doesn't qualify. Second, it has to be a URL with the `https` scheme and no query or fragment components, per RFC 8414 Section 2. An added query string breaks the second rule. Send precisely the identifier in your metadata, and consult the current MCP specification for authoritative requirements, since the SEP doesn't track later changes.